# Worked example: tuning cma-dispatcher on the direct path

A team runs `cma-dispatcher`, the process that gives each Claude Managed Agents (CMA) session a Kubernetes sandbox pod, on the GKE add-on, which needs the `direct` claim mode. Their pods sometimes take longer than two minutes to start, sessions write large files, and their log pipeline parses JSON. Every configuration flag defaults to its `CMA_DISPATCHER_*` variable, so they set these:

```sh
CMA_DISPATCHER_CLAIM_MODE=direct
CMA_DISPATCHER_WORKSPACE_CLAIM_SIZE=20Gi
CMA_DISPATCHER_HANDOFF_WAIT=180s
CMA_DISPATCHER_MAX_CONCURRENT_HANDOFFS=4
CMA_DISPATCHER_RETENTION_DAYS=14
CMA_DISPATCHER_LOG_FORMAT=json
```

**Storage.** Each session's `/workspace` claim grows from the default `10Gi` to `20Gi`. `CMA_DISPATCHER_WORKSPACE_STORAGE_CLASS` stays empty, so the cluster's default StorageClass applies. The team rejected a size of `0`, since that uses an emptyDir and a suspend would discard it. Both workspace settings belong to the direct path.

**Timing.** A session now has 180 seconds, up from 120, to reach a running pod that collects its work item. The queue's reclaim window is twice the wait, so it moves from 240 to 360 seconds. The `30s` limit on a single CMA API request and the `5m` sweep of sandboxes against the API are left alone.

**Concurrency.** At most four sessions are provisioned at once. Left at `0`, the dispatcher would read the warm pool's replicas and fall back to 8 if that read failed.

**Cleanup.** Suspended sandboxes idle for more than 14 days are deleted. The default of `0` turns this off.

**Serving and logs.** Logs switch from `text` to `json`. The HTTPS listener stays on `:8443`, using `tls.crt` and `tls.key` from `/etc/cma-dispatcher/tls/`.